`nda-review`, the NDA triage skill in the commercial-legal plugin of Anthropic's claude-for-legal repository, starts from a stated premise: "Most inbound NDAs are fine. A few have landmines." It aims to sort non-disclosure agreements in under a minute so that legal reads only the ones that matter. Each rating has a goal. A GREEN NDA should need nothing more than a signature, a YELLOW one needs a lawyer's eyes on one or two specific things, and a RED one stops before anyone wastes time.